**I assumed Claude only reads JPEGs and PNGs. Do I have to convert the WebP picture I saved from a website?**

There's no need to convert it. Claude supports four image formats for upload, and WebP is one of them. The complete list is JPEG, PNG, GIF and WebP, so your assumption covered only half of it. A GIF file is accepted too. Upload your WebP picture to Claude as it is. If you have an image in a format outside those four, saving it as JPEG, PNG, GIF or WebP puts it in a format that Claude supports.